**Using `groups` on every upstream to pin a team**

`groups` lists can confine a team to a single upstream, or inference destination, in the Claude apps gateway (Claude Code v2.1.314 or later on every replica). Two conditions must hold in `gateway.yaml`: every upstream has a `groups` list, and no other upstream names an identity provider group that the team's developers belong to. There are two costs. The pinned team has no failover, and developers who are in none of the listed groups get a `400` on their requests.